A business school lecturer named Owen is preparing a class on startup growth. A student shows him advice from a Claude plugin that carries the names of two founders and asks whether she can quote it as their words.

Owen tells her that she cannot. The plugin is Marketing Brain - SaaS, eCommerce & Sales, published by Poptin in the Claude marketplace. It gives two founder perspectives, and both are AI-simulated. They are inspired by the public work of Tomer Aharon and Gal Dubinski, and Poptin states plainly, "The founders don't participate." The answers therefore come from an AI simulation and are not messages from either person. If the student cites the advice, the accurate description is an AI-simulated perspective inspired by Aharon's or Dubinski's public work, produced by the Marketing Brain plugin.